**Q: I thought only subagent delegation created threads in Claude Managed Agents. Is there another origin, and can my Ruby code tell which is which?**

There are two origins. In a multiagent session every agent works in its own session thread, and a workflow run creates session threads as well.

The field to check is `workflow_run_id`. It holds a value only on a run's threads and is empty on all others. In Ruby, empty means `nil`, so a thread whose `workflow_run_id` is `nil` doesn't belong to a run. Other languages express the empty value their own way:

| Where | Empty value |
| --- | --- |
| API | `null` |
| Python, Rust | `None` |
| Ruby | `nil` |
| Java | `Optional.empty()` |
| Go | `""` |

Session threads are part of the Managed Agents beta (header `managed-agents-2026-04-01`).